The product manager of a pet supplies app wants to set limits on what goes in a cart, state the store's own rules, and choose which systems the assistant has switched on. She asks her engineer where such settings go in the shopping agent from Anthropic's repository anthropics/commerce-agents.

They go in `ShoppingAgentConfig`, defined in `config.py` of the `shopping_agent` package under `shopping-agent/core`. It holds four kinds of setting: capabilities and domain rules, the `enable_*` system switches, cart caps, and grounding lexicons.

Constructing a `ShoppingAgentConfig` is one of the two things a deployment does, the other being to implement `StorefrontBackend`. The core package holds what the agent's three paths agree on, so this configuration type is common to the Messages API, Claude Agent SDK and Managed Agents paths.